Customers of a custom cake shop attach inspiration pictures to their orders, and the shop's developer has been converting every upload to JPEG before asking Claude Opus 5.6 to describe the design. Much of that conversion is unnecessary. Claude's vision input accepts four formats, each with its own media type:

- JPEG: `image/jpeg`
- PNG: `image/png`
- GIF: `image/gif`
- WebP: `image/webp`

Files in these formats can go into an `image` content block as they are, and only other formats need converting.

Animated files need more care. Animations are unsupported, so when a customer uploads a GIF of a cake spinning on a turntable, only the first frame is used. To have the back and sides described as well, the developer extracts a few frames and sends them as separate still images in one request.